**Q: I'm new to the commerce-agents repo. If the merchant agent recommends a rate and I haven't said yes to anything, how does that show up?**

Under the pricing-promotions skill in Anthropic's anthropics/commerce-agents repository, a rate recommendation that the operator has not picked yet goes out as figures in `present_metrics`. The drivers, meaning the reasons behind the recommendation, are explained in Claude's text. The output is split in two: the numbers appear through `present_metrics`, and the explanation appears in the written reply. For a date-bound recommendation, the skill has Claude anchor on occupancy or sell-through pace for those dates and give the dates or days-out figure driving each range or tier.